# Look-Alikes Compared: Distinctions Drawn by the statistical-analysis Skill

Several instructions in the `statistical-analysis` skill, part of Anthropic's Data Analyst plugin in anthropics/knowledge-work-plugins, depend on telling apart things that appear the same at first.

**Three kinds of outlier.** The skill tells Claude not to remove extreme values automatically, because each must first be investigated and classified.

| Kind | Treatment | Skill's example |
|---|---|---|
| Data error | Fix or remove | Negative ages, timestamps in year 1970 |
| Genuine extreme | Keep, and consider robust statistics | Median instead of mean |
| Different population | Segment out for separate analysis | Enterprise vs. SMB customers |

**Point anomaly and change point.** For a time series, the method is to compute an expected value from a moving average or the same period last year, measure the deviation from it, and flag whatever passes a threshold, typically 2-3 standard deviations of the residuals. A point anomaly is one unusual value. A change point is a shift that persists.

**Statistical and practical significance.** The first means that chance is an unlikely explanation for a difference. The second means that the difference is big enough to matter for business decisions. Large samples commonly produce results that are statistically significant yet practically meaningless.

**Correlation and causation.** Saying that users of feature X have higher retention describes an association, and the skill allows it. Saying that feature X causes higher retention needs more evidence. Given a correlation between A and B, Claude is to consider explicitly whether B causes A (reverse causation), whether a third factor C causes both (a confounding variable), or whether the pattern is a coincidence, as spurious correlations are inevitable with enough variables.